**New to healthcare data here. What exactly is an NPI, and where does Claude's NPI Registry connector get its information?**

An NPI, or National Provider Identifier, is a unique 10-digit identification number. HIPAA requires it for covered healthcare providers in the United States. The NPI Registry connector for Claude provides programmatic access to the NPPES NPI Registry API v2.1 from the Centers for Medicare & Medicaid Services (CMS). NPPES stands for National Plan and Provider Enumeration System. Through that access, Claude can validate NPI numbers, retrieve provider information and search the registry. Having an NPI does not prove that a provider is licensed, which is something to check with the state licensing board.